**Giving different teams different Claude Desktop configurations**

Teams that need different Claude Desktop settings can be told apart by a claim in the token that the app presents. A bootstrap server, the self-hosted HTTPS endpoint that serves configuration to the app, checks `payload.groups` for Okta users, where `groups` is a claim on a custom authorization server. For Microsoft Entra ID users it checks `roles`, which reflects an app role like `cowork-power-user` that was defined on the registration and given to a group through **Enterprise applications → Users and groups**. The resulting layout, one profile per directory group or app role, is the usual bootstrap pattern.